A contractor emails a brewery's developer a JSON file of deeply nested settings for a batch-planning agent. Some of the nested fields have no matching command-line flag, and the developer wonders how to submit them and whether the file is safe to run unread.

The `ant` CLI takes a JSON or YAML document on standard input (stdin) for nested or multiline request bodies. It sends every field in the document, including nested ones that no flag matches. Agents are in beta, so the command uses the `beta:` prefix:

```bash
ant beta:agents create < body.json
```

Read the file first. The CLI expands file references such as `@./notes.txt` in the document: it reads the named file and sends the contents in the request. The document can name any file that you can read, so use it only if you trust its origin as much as your own command line.